January 2025 marked the retirement of the RSS feed at `https://ofac.treasury.gov/recent-actions`, which left email as the supported way to follow OFAC Recent Actions. A second discontinued feed belonged to ENISA, whose replacement subscription mechanism was still pending as of the May 2026 URL verification. Both notes are recorded in the Regulatory Source Catalog that accompanies the reg-feed-watcher skill in the regulatory-legal plugin of Anthropic's claude-for-legal GitHub repository, under its list of sources without feeds.